**Q: Before I add MakeBox for Pinterest to Claude, can someone give me the names of the pieces that come with it?**

Six named components ship with the MakeBox for Pinterest plugin: `connect-pinterest`, `create-pin`, `manage-boards`, `pinterest-insights`, `pinterest-workspace` and `plan-pin-schedule`. In that order, they deal with accounts and plans, writing and publishing a single Pin, boards and sections, analytics and trends, the panel beside the chat, and the content calendar. The plugin also includes `makebox-pinterest-manager`, described as a Pinterest content manager for the user's own accounts. Separately, a connector named Makebox Pinterest links the plugin to `pin.makebox.ai`.